**The `tool_use` block returned for a forced tool**

A `tool_use` block is the part of a Claude API response that requests a tool call. It carries the tool's `name` and an `input` that Claude fills in, and the message's `stop_reason` is `tool_use`. With `print_sentiment_scores` forced through `tool_choice`, `claude-haiku-5-5` turned the tweet "Holy cow, I just made the most incredible meal!" into this Python SDK object (id shortened):

```python
ToolUseBlock(id='toolu_01...', input={'positive_score': 0.95, 'negative_score': 0.02, 'neutral_score': 0.03}, name='print_sentiment_scores', type='tool_use')
```

Claude Haiku 5.5 may place thinking blocks first, so blocks should be read by type. Claude Opus 5.5, Claude Sonnet 5.5 and Claude Fable 5.1 reject forced `tool_choice` with a 400.